Deciding whether code runs before authentication or without a victim's involvement requires knowing where those boundaries actually lie in the program. For each authentication mechanism, the precise point where a peer gains authenticated status is written down as file:line. On client or agent targets, the zero-interaction input paths are identified along with the code that receives them. Both records come from the code itself, in the second step of the Early Reachability Audit in Anthropic's Claude Security plugin for Claude Code.